**Q: I've used pypdf for years. For pulling text out of a very large PDF, `pypdf.extract_text()` is still the go-to, isn't it?**

Not according to the pdf skill's reference in Anthropic's anthropics/skills repository, which advises avoiding `pypdf.extract_text()` for very large documents. Its text extraction tips pick the tool by the kind of output you need. When plain text is the goal, the reference says `pdftotext`, a poppler-utils command-line tool, is fastest. When the content is structured data or tables, it recommends the Python library pdfplumber. The warning about pypdf is limited to very large documents, and the same reference calls `page.extract_text()` with pypdf in its batch-processing example.